The Spend limits page of the Claude Console, `platform.claude.com/spending/spend-limits`, is where a workspace gets a monthly spending cap. Under **Workspace limits**, select the workspace from the dropdown menu, then click **Set limit** or **Adjust limit** next to **Monthly spend limit**. There is a platform exception: spend limits are not available for the default workspace on Claude Platform on AWS or on Claude Models on Google Cloud (Anthropic managed).